**Q: I've been writing prompts for Claude for a long time and I trust my instincts. I edit, glance at the output, and move on. Isn't prompt engineering guesswork anyway?**

It doesn't need to be. A glance at changed output shows that something is different, and a different variation isn't necessarily an improvement. A systematic prompt evaluation workflow removes that guesswork. You draft a prompt, build a dataset of sample inputs that represent production use, feed them through Claude, have a grader score each response (typically 1 to 10), then change the prompt and repeat. Each version ends up with an average score. Comparing those averages gives you confidence that an edit is an actual improvement rather than just another variation of the same prompt.